**Which betas do thinking titles and progress updates need on the Claude API?**

*I'm trying out `display` options in `thinking`. The error lists only two values, yet I've seen others mentioned.*

```text
thinking.{type}.display: Input should be 'summarized', 'omitted'
```

This 400 `invalid_request_error` appears when the `display` value is unknown, or when it's `"updates"` and the request lacks the beta. Either send a listed value or add the beta for the option that you want:

| `display` value | Feature | Beta |
|---|---|---|
| `"updates"` | Progress updates | `thinking-display-updates-2026-08-18` |
| `"titles"` | Thinking titles | `thinking-display-titles-2026-12-01` |

With `"titles"`, only streaming requests get titles, and not every block gets one.